The intake of the `matter-workspace` skill in Anthropic's claude-for-legal product-legal plugin offers set choices for two fields. The matter types for product-legal are launch, feature review, marketing claim review, risk deep dive, product area (standing) and other. The confidentiality levels are standard, heightened and clean-team. Choosing heightened prompts extra care in cross-matter settings.